**Why a run stops early with an `unverified` report**

A report marked `unverified` after a run that ended early can be the result of a change to the checkout. Such a change normally halts the work once the current stage completes and gives the report that label. The way to avoid it is to leave the checkout untouched while the run is in progress. Users are also asked to keep Claude Code open to the end and to use auto mode. These rules apply to the attack surface analysis of the Claude Security plugin for Claude Code.